**Three things a Claude Code plugin policy block can target**

An organization's managed settings can stop a plugin by blocking the plugin itself, the marketplace it comes from, or one of its dependencies, and the administrator can say which entry is responsible. Install or update refusals sometimes state the cause: `Plugin "<name>" depends on "<dep>", which is blocked by your organization's policy` or `Plugin "<name>" is from marketplace "<marketplace>", which is blocked by your organization's policy`. The general form is `Plugin "<name>" is blocked by your organization's policy and cannot be installed`, ending `cannot be enabled` for an enable.